**Async tool availability on the Messages API**

Async tools, which let an application answer a slow tool call right away and send the result later, launched on the Messages API on December 9, 2026. Support depended on both the platform and the model. On the Claude API, the Models API exposed each model's support in this value:

```
capabilities.async_tools.supported
```

Developers who wanted the types for async tools had to update to the latest version of their SDK.